An identity administrator at a logistics company runs the service that signs users in and issues access tokens for an internal Model Context Protocol (MCP) server. Client developers have asked her for a way to tell that a redirect came from her service, including redirects that report a failure.

Her service is the authorization server in the MCP authorization specification (version 2026-07-28), which covers HTTP-based transports. Authorization servers SHOULD include the `iss` (issuer) parameter in authorization responses, error responses included, as defined in RFC 9207 Section 2. Sending it is a recommendation in this version, but it brings a firm obligation: a server that includes `iss` MUST advertise this in its metadata by setting `authorization_response_iss_parameter_supported` to `true`.

She therefore makes two changes. Success and error redirects both carry `iss`, and the metadata document sets `authorization_response_iss_parameter_supported` to `true`.